The system prompt for a shell-scripting course's teaching agent mentions `$HOME`. After the developer creates the agent from text written inline in a script, the prompt contains her own home directory path where the variable name should be.

The shell expanded the variable before Anthropic's `ant` CLI, the command-line tool for the Claude API, received the body. A heredoc is inline text fed to stdin up to a closing delimiter. Quoting the opening delimiter, as in `<<'YAML'`, disables shell expansion inside it:

```sh
ant beta:agents create <<'YAML'
name: Shell Tutor
model: claude-opus-5-6
system: |
  You teach shell scripting. Explain variables such as $HOME.
tools:
  - type: agent_toolset_20260401
    default_config: {permission_policy: {type: auto}}
    configs:
      - {name: web_fetch, enabled: false}
      - {name: web_search, enabled: false}
YAML
```

The fields `name`, `model`, `system` and `tools` define a Claude Managed Agents agent (beta), and the unquoted `YAML` line closes the body.